**The Message Batch object returned by Create a Message Batch**

Create a Message Batch (`POST /v1/messages/batches`) in the Claude API submits many Messages API requests at once. When the call succeeds with HTTP 200, the response body is a Message Batch object, typed `BetaMessageBatch` in the beta API reference. It has ten fields: `id`, `type`, `processing_status`, `request_counts`, `results_url`, `created_at`, `expires_at`, `ended_at`, `cancel_initiated_at` and `archived_at`. The `type` field is always `"message_batch"`. The object describes the batch itself. The results of the individual requests arrive later in a file at `results_url`, which is specified only once processing ends.